On her first week as communications officer at a regional museum, Ingrid inherits accounts that are managed through Antwork and is asked for an overall verdict on how healthy they are. A single metric will not do. The Antwork plugin for Claude has a skill for this, `antwork-audit`. Its marketplace listing says to use it when a user wants a full audit, health check or scorecard of a social-media presence managed through Antwork. The areas it covers include engagement performance, voice consistency, posting cadence and content quality. Because the museum's presence is managed through Antwork, it meets the skill's condition, and Ingrid can ask in chat for a scorecard spanning those areas.